Whether `anthropic-beta: efs-2026-10-01` is added for you depends on the kind of Admin API request. The `ant` CLI and Anthropic SDKs like Python, TypeScript, and C# take care of your credential and `anthropic-version` throughout an Amazon S3 setup for the Enterprise Frontier Safeguards (EFS) beta. They leave the beta header off workspace requests that set `inference_data_privacy`, where you must provide it. They include it on requests for Anthropic's record of your bucket, the resource named External Storage.